Grace is new to quality assurance and is drafting her first browser test. She assumes the file must begin with code that starts the app and end with code that stops it.

With the webapp-testing skill from Anthropic's anthropics/skills repository, it doesn't. A script run through the skill's helper, `scripts/with_server.py`, includes only Playwright logic, because the servers are managed automatically. The skill's example is:

```python
from playwright.sync_api import sync_playwright

with sync_playwright() as p:
    browser = p.chromium.launch(headless=True) # Always launch chromium in headless mode
    page = browser.new_page()
    page.goto('http://localhost:5173') # Server already running and ready
    page.wait_for_load_state('networkidle') # CRITICAL: Wait for JS to execute
    # ... your automation logic
    browser.close()
```

The script imports `sync_playwright`, launches headless Chromium, opens a page and goes to the local address, where the server is already running and ready. It waits for `networkidle` so the JavaScript executes. Grace's own steps replace the placeholder comment, and `browser.close()` ends the run.